**Q: Am I right that /draft-response in Anthropic's customer-support plugin only uses a CRM or ticketing tool when one is connected?**

Yes. The skill marks both placeholders, ~~CRM and ~~support platform, with "if connected". When a CRM is connected, Claude is told to consult it for account details and plan level, contact information and key stakeholders, and previous escalations or sensitive issues. When a support platform is connected, the instruction is to look there for related tickets and their resolution, known issues or workarounds, and SLA status and response time commitments. To check which tools are connected, the skill refers you to CONNECTORS.md.